A jeweller has a generated ad in which a model wears a ring with a fine inscription, and the box carries small printed lettering. He wonders whether raising the video's resolution will make the inscription easier to read.

The QuickDesign skill cautions that its Topaz model, `topaz-video-upscale`, does not add detail. What it does is invent plausible textures from neighborhood context, meaning the surrounding parts of the image. The skill reports that results vary with the subject: faces hold up reasonably, while fine product detail such as engraving or label text can soften. For the jeweller, the model's face is likely to come through acceptably, but the engraving on the ring and the lettering on the box are the kinds of detail that the skill says may end up softer.